**We tuned three specialists for our Claude Managed Agents app and want no improvised helpers, neither in delegation nor in workflow runs. How do we lock that down?**

Disable `inline_agents` in both members of the `multiagent_20261001` block. Under `subagents` it limits the agent's direct delegation to the listed roster, and under `workflows` it stops a workflow from defining its own agents. In Python:

```python
multiagent={
    "type": "multiagent_20261001",
    "subagents": {"type": "enabled", "predefined_agents": [...],
                  "inline_agents": {"type": "disabled"}},
    "workflows": {"type": "enabled", "predefined_agents": [...],
                  "inline_agents": {"type": "disabled"}},
}
```

Wherever you disable it, the matching `predefined_agents` list must contain at least one agent, or the API answers with a 400. The two lists are separate, so name your specialists in each. This beta type isn't accepted on Amazon Bedrock.